A night-shift supervisor is shown an analysis claiming that his crew produces more defects than the others, and it does not match what he sees on the floor. One possible cause is described in the time-alignment reference of the `root-cause-capa` skill in Anthropic's Claude for Manufacturing plugin. A shift that crosses midnight belongs to one production day, and which day is a per-plant rule captured during the plugin's `onboarding` skill.

If that rule is wrong, clustering by shift silently inverts. Night-shift events land on the wrong day, and the pattern check reports a difference between shifts that is really a difference in bookkeeping. The skill has Claude read the production-day boundary and cross-midnight attribution rule from the `## Plant context` block and state the boundary rule in the evidence appendix, where it can be checked.